Before pushing Claude Haiku 5.5 above `high` effort, run two checks. Confirm on your evals that quality actually improves, and then measure the same work on Claude Sonnet 5.6 for performance, cost and speed. If the higher level is still the choice, thinking cannot be disabled there, since that returns a 400 error. Leave the `thinking` field out or send `thinking: {"type": "adaptive"}` to use adaptive thinking. These conditions apply to the `xhigh` and `max` effort levels.